**Reviewing a PR that adds a compliance key with the delete scope to our repo's config. What can that scope destroy, and would an admin key be safer to check in?**

Reject the PR. In the Compliance API, a Compliance Access Key with `delete:compliance_user_data` can permanently delete four kinds of content: chats, files, projects and code artifacts.

Swapping in a Console Admin API key (`sk-ant-admin01-...`) doesn't make the commit acceptable, because the same storage rule applies to both key types. Neither a Compliance Access Key nor a Console Admin API key should ever be stored in source control or in SIEM forwarder configuration. Treat both like production database credentials and move them into a secrets manager.